A procurement analyst wants an AI agent to read supplier documents and summarize them. Her security reviewer asks what happens if a document contains hidden text telling the agent to do something else. That attack is prompt injection. Jason Clinton, Anthropic's Deputy CISO, defines it in his CISO guide to agentic AI: an attacker hides instructions inside content the agent reads, and the agent follows the attacker instead of the user. Any agent that touches untrusted content could be exposed, depending on how robust the model's defenses are, and third-party documents count as untrusted. Clinton says that as models grow more capable they are getting meaningfully better at resisting injection, and that attack success rates keep falling. He adds that those rates are not zero, so the reviewer's question still applies to her supplier documents.